**Q: All our custom tools use the `auto` permission policy, so I deleted the approval code from our Claude Managed Agents app. The TypeScript SDK's session tool runner covers that now, doesn't it?**

It doesn't, so put that code back. The session tool runner, which ships in the Python, TypeScript and Go SDKs, executes custom tool calls on your behalf, but it makes no approval decisions. Each `agent.custom_tool_use` event carries an `evaluated_permission`, and a tool set to `auto` can produce `ask`, just as an `always_ask` tool does. For each `ask`, your application's own event loop has to allow or deny the call by sending a `user.tool_confirmation`. The latest SDK holds the call until that confirmation is sent. An older SDK can run every call, even a denied one, so upgrade before relying on `auto`.